An online furniture shop rewrites its product descriptions once a week with Claude Opus 4.8, looping through the catalog one request at a time. The run uses about 10 million input tokens and 2 million output tokens, and the owner wants a smaller bill.

Claude Opus 4.8 has a base price of $5 per million input tokens and $25 per million output tokens. At those rates the weekly run costs $50 for input plus $50 for output, or $100.

The Batch API (Message Batches API) gives a 50% discount on both input and output. Submitting the same catalog work to `claude-opus-4-8` as batch requests brings the rates to $2.50 and $12.50 per million tokens, so the run costs $25 plus $25, or $50. The developer keeps the same model and moves the job from synchronous Messages API calls to batches.